**`sampling/createMessage` and form elicitation dialogs (MCP Inspector TUI)**

`sampling/createMessage` is the sampling request that an MCP server sends to a client. The MCP Inspector TUI, the Inspector's terminal interface, displays its messages, system prompt and token budget, with a response form below that holds three fields: text, model and stop reason. Submitting that form approves the request.

A form elicitation is handled in a similar way. The TUI renders the schema that the server requested using the same form that it builds for a tool's inputs, including multi-select fields, and submitting it accepts the elicitation.